Interpreting a limit of `"50000"` or a spend of `"12050.5"` requires knowing which money the numbers count. Rows from the Claude API's beta List Effective Spend Limits endpoint, supported only for Claude Enterprise organizations, state both `amount` and `period_to_date_spend` in the organization's billing currency, using its minor unit. The row names that billing currency by its ISO 4217 code in the `currency` field, and for `"USD"` the minor unit is cents.